**Did Anthropic ship something that merges chat and Cowork? When was that?**

Yes. On October 8, 2026, Anthropic announced that unified Claude was available in public beta. Unified Claude is one place for both chat and Cowork. The announcement was aimed at admins on Team and Enterprise plans, who could opt in to the beta for their organizations. Because it was an opt-in release, the feature was off by default, and an organization had to choose to enable it. Team and Enterprise were the two account types that the announcement named.